An administrator governing plugins and channels in Claude Code picks a key by the outcome wanted. Shutting out whole plugin marketplace sources calls for `blockedMarketplaces`. Stopping plugins whose installation runs a marketplace-declared command calls for `disableCommandPluginSources`. Permitting channels across the organization calls for `channelsEnabled`. Developers cannot set these in `~/.claude/settings.json` or a project's settings files, because Claude Code reads all three from managed settings only.